Cleanup after mounting a file in Claude Managed Agents is split between the platform and the developer. Creating a session with a file resource produces a copy scoped to that session, and the platform garbage-collects the copy with the session. The file that the developer first uploaded is not removed that way and remains until it is explicitly deleted. In the TypeScript SDK, the call for that is `files.delete(uploaded.id)`, using the ID returned by the upload.